**Will an automated invitation buy another seat?**

Priyanka controls software spending at an architecture firm whose plan gives it a fixed number of purchased seats. IT wants to automate invitations. She worries that a busy hiring month could trigger purchases, and IT asks how to choose a seat level for each person.

The Claude API's Create Invite endpoint, `POST /v1/organizations/invites`, answers both questions. On plans that draw members from a finite pool of purchased seats, an invite automatically consumes a seat from the lowest tier that has availability. The request has no seat-tier parameter, so the script cannot pick a tier.

When no seat is free, the endpoint does not purchase one. The request fails with a 400 error instead. IT's script therefore needs to handle that 400 response, and Priyanka knows that a full pool stops the invitation.